# Decision Guide: Start a New Claude Code Subagent or Resume One?

Claude Code creates a fresh subagent instance on every invocation, so a follow-up request forces a choice between starting over and asking Claude to resume the agent that already did the work. These questions settle it.

**Does the follow-up build on what the subagent already did?** Ask for a resume in plain words, for example: "Resume that subagent and have it analyze the authorization logic." Invoking the subagent again would produce a new instance instead of continuing the earlier one.

**Do you know in advance that the work will continue?** Delegate it to the `general-purpose` subagent or to a custom subagent that you defined. Claude normally receives an agent ID when a subagent completes, but the built-in Explore and Plan agents may end without handing over an ID that Claude could resume them with. Keep those two for research that needs no second round.

**Did the output come back marked as partial?** Claude Code applies that mark when a subagent stops at its `maxTurns` limit, the cap on how many turns it may take. The work is unfinished, and Claude can resume the subagent so that it continues from where it stopped.

**Does the next step fit the tools of the first run?** A resumed run keeps the tool set from where the subagent first ran, so check that those tools cover the follow-up. When they do, resuming has a further benefit: the run can keep reading the prompt cache that the original run warmed.

| Situation | Choice |
|---|---|
| Follow-up on the same work | Resume |
| Output marked partial at `maxTurns` | Resume |
| Work you plan to continue later | Start with `general-purpose` or a custom subagent |
| Unrelated task | New invocation |